Whether an environment has been archived can be read from one field in the Anthropic Terraform provider's `anthropic_beta_environments` output: null means it has not been, and otherwise `archived_at` gives the time of archiving. That time is a string in RFC 3339 format. The same format is used for the creation time and the last update time, found in `created_at` and `updated_at`.